To watch uncommitted changes while Claude is editing, a Claude Code user in fullscreen mode can open a panel next to the conversation. This diff panel arrived in release 2.1.260 and is switched on and off with `/diff`. For clearing the transcript view in fullscreen mode, the same release changed the behavior to match a terminal `clear`, with scrolling up revealing what came before. The keys for that are `ctrl+l` / `cmd+k`.